Before a deck goes to a client as final, a person needs to review it. Slides holding highly sensitive or regulated data call for proper controls, and decisions about design and narrative flow stay with the author. These three points mark the current limitations of the Claude for PowerPoint add-in, which is not recommended where that review, those controls, or that judgment would be missing.